An operations engineer maintains a network incident triage agent on Claude Mythos 5.1. One run used several server tools, was refused, and finished on another model with a discounted retry. Expecting the failed attempt to vanish from the bill, he finds the tool charges still there.

Nothing is wrong with the bill. The discount came from fallback credit, a beta feature of Claude Platform (header `fallback-credit-2026-07-01`) in which a retry redeems the credit token that a refusal carries. The credit applies to the retry alone: tokens that the refused request read from its cache are billed at the fallback model's cache read price rather than its write price. It doesn't refund the refusal, and it doesn't refund server tools that ran before the refusal. Which refusals are billed is a separate matter of refusals and fallback pricing. Continuing from the partial response keeps finished tools from being billed again.